**Exact shape of the reply message**

*Need a known-good example of answering a tool call that came from code execution.*

For programmatic tool calling on the Claude API, where Claude's code invokes your tool from the code execution container (`code_execution_20260120` or later), send a `user` message like this one:

```json
{
  "role": "user",
  "content": [
    {
      "type": "tool_result",
      "tool_use_id": "toolu_01",
      "content": "[{\"customer_id\": \"C1\", \"revenue\": 45000}]"
    }
  ]
}
```

The outer `content` array has a single kind of block, `tool_result`, and in this example the data travels as a JSON-encoded string. Putting the following block into that same array turns the message invalid, because no text may accompany results for pending programmatic calls:

```json
{ "type": "text", "text": "What should I do next?" }
```